An astronomy club's observing planner, written in Java, streams Claude's list of tonight's targets. The developer tried to deserialize the text after every event, and each attempt failed on a half-finished object such as an unclosed brace.

The planner is using structured outputs, the Claude feature that makes a response follow a JSON schema, and that feature does work with streaming. The failure comes from timing. A streamed response is spread over many stream events, and the JSON can be deserialized only when the full response has been gathered.

The Claude Java SDK supplies `MessageAccumulator` for this job. It collects the JSON strings from the stream, so the planner needs no buffer of its own. The developer lets it accumulate until the response is complete and deserializes afterwards, by calling `MessageAccumulator.message(Class<T>)` with the planner's result class.